Devon, a backend engineer, is assembling a news search chatbot around Claude. He has his articles and a MongoDB database, and he still needs a way to turn each article into an embedding, the numeric representation used in vector search. He was about to hand-write HTTP calls to an embedding service.

The Claude Cookbook tutorial "How to build a RAG system using Claude and MongoDB", published March 6, 2024, uses the `voyageai` package for this job. It is the official Python client library for accessing VoyageAI's suite of embedding models, and the tutorial requires a VoyageAI API key. After installing it, the notebook creates a client with a key stored in Google Colab secrets:

```python
from google.colab import userdata
import voyageai

vo = voyageai.Client(api_key=userdata.get("VOYAGE_API_KEY"))
```

The tutorial limits its demo to 500 documents because of the VoyageAI API rate limit.